**Do mid-conversation system messages save money by themselves?**

*Manager asked me to estimate savings from appending system messages instead of rewriting our prompt. We've never touched caching settings.*

In that setup the caching benefit is zero. A mid-conversation system message in the Claude Messages API preserves a cached prefix, but a prefix is cached only if you opt in to prompt caching. Opting in means including a `cache_control` field, either at the top level of the request for automatic caching or as an explicit breakpoint. Without one, nothing is cached, and each request pays the regular input token price for the whole conversation. Once caching is enabled and the conversation meets the minimum cacheable prompt length, a request that appends a `role: "system"` message reads the already-cached turns from cache instead of processing them again.